**Two batch services in the Go client?**

*Autocomplete shows me `client.Messages.Batches` and also `client.Beta.Messages.Batches`. Is one of them deprecated? Which should a new Go project call?*

Each one has its own job in the Claude Go SDK. Ordinary message batches, the asynchronous Messages API jobs billed at 50% of standard prices, go through `client.Messages.Batches`. As soon as a batch depends on a beta feature, it has to go through `client.Beta.Messages.Batches`, which works with `Beta`-prefixed types such as `BetaMessageBatchNewParams`.

For a new project, ask whether the batch needs a beta. If it doesn't, use the standard service. If it does (the `output-300k-2026-03-24` beta, for instance, which covers supported models but not Claude Opus 5.6 or Claude Sonnet 5.6), use the beta service.